An administrator at a design agency, Rafael, notices that a junior designer's assistant lists tools that the server shows only to project leads. The designer signed in with her own access token, and both accounts go through the same shared gateway.

The cause is a caching hint defined in the Model Context Protocol (MCP) specification, version 2026-07-28. The server answered a lead's authenticated `tools/list` call with `cacheScope: "public"`, a field value declaring that the response holds no user-specific data. Such a result may be cached by a client and shared outside the initial request's authorization context, so different access tokens can use the same cache. Since this list is filtered per user, the server should return `cacheScope: "private"`, under which caches MUST NOT be shared across authorization contexts. The server MUST also apply per-primitive access controls instead of relying on `cacheScope` alone.